**I searched the Anthropic Rust SDK for a Cargo feature called something like "structured-outputs" or "json-schema." What's the one that generates schemas from types really named?**

The name you're after is `schemars`. A JSON schema describes the shape of JSON data, and for structured outputs with Claude the Rust SDK can derive that schema from your own Rust types. The `schemars` Cargo feature adds this capability to the `anthropic` crate:

```bash
cargo add anthropic --features schemars
```

Suppose your program has a type for a recipe with a title and a list of ingredients. With the feature on, the schema for structured outputs can be derived from that type. The SDK is in beta, so minor releases before 1.0 can include breaking changes.